# `SubagentStop` output that keeps a subagent running

A Claude Code `SubagentStop` hook can keep the subagent running in two ways, as Stop hooks do. It can return `decision: "block"` with a `reason` field, or it can return `hookSpecificOutput.additionalContext`. In the second form, also set `hookEventName` to `"SubagentStop"` inside `hookSpecificOutput`. The subagent receives the text in either case.

```json
{"decision": "block", "reason": "Run the tests before finishing"}
```

```json
{
  "hookSpecificOutput": {
    "hookEventName": "SubagentStop",
    "additionalContext": "Run the tests before finishing"
  }
}
```